**Listing, reading, deleting and reassigning Revenue Accelerator conversations**

Listing conversations in Zoom Revenue Accelerator and getting the information for a conversation need different read scopes, and deleting one by ID or changing its host ID each need another. The Zoom plugin in Anthropic's knowledge-work-plugins repository maps these endpoints to granular OAuth scopes in `granular-scopes.md`, each plain or with `:admin`. The lines follow the order list, get information, delete, update host:

```
zra:read:list_conversations    zra:read:list_conversations:admin
zra:read:conversations         zra:read:conversations:admin
zra:delete:conversations       zra:delete:conversations:admin
zra:update:conversation_host   zra:update:conversation_host:admin
```